The Verisk XactRestore plugin, which connects Claude to Verisk's XactRestore for natural-language estimating, provides 18 tools. Grouped by their names, three concern jobs, two concern projects, five concern estimate rooms or areas, and seven concern construction line items. The remaining one, `GetCompany`, covers company information and is the last tool named on the plugin's Claude marketplace listing.